**I'm new to Claude Tag. What actually determines how it acts in a channel?**

Four layers shape Claude Tag's behavior, and each is configured in its own place:

1. **Connectors**: the systems Claude can reach and the credentials it uses for them.
2. **Plugins and skills**: instructions for using a tool or following a process.
3. **Custom instructions**: standing guidance read in every session at a scope.
4. **Channel memory**: facts Claude saves while working in a channel.

A useful way to split them: connectors and plugins decide what Claude *can* do, and instructions and memory shape *how* it does it. So if Claude lacks access to a system, look at connectors; if it has access but formats reports the wrong way, look at instructions or memory.